**Q: Which Claude models still take `top_k` or `top_p` on API version `2026-10-21`? An older one, maybe?**

None of them. Claude API version `2026-10-21` accepts no sampling parameters on any model, old or new. Sending `temperature`, `top_p` or `top_k` returns a 400 error, so choosing an earlier model such as Claude Haiku 4.5 doesn't help. Remove all three fields from requests on that version.

Sampling parameters still exist on version `2023-06-01`, with limits by model. The full ranges apply only to Claude Opus 4.6, Sonnet 4.6, Opus 4.5 and Haiku 4.5 without thinking: `temperature` 0–1, `top_p` 0–1 and `top_k` of 0 or more.